**Why a command can run without the provider's decision**

Shell commands in a Claude tab session set to **Manual** mode usually go ahead even when the safety review returns nothing about them. This applies to Claude Desktop 19.28495.1 or later on an LLM gateway deployment, where the model provider behind the gateway does the reviewing. A command having run therefore doesn't show that the provider examined it, because the command may simply have received no verdict, which is the name for the provider's decision on an action.